**Choosing the model effort level in Claude Code**

To give one skill or slash command its own effort level, an author puts `effort` in its frontmatter, the metadata block at the top of the file. Claude Code 2.1.80 introduced this override on March 19, 2026, and it takes effect upon invocation. Setting the level by hand came earlier, on March 14, 2026, with the `/effort` command in 2.1.76. Users who run on auto could, as of 2.1.80, see its current resolved level in `/effort`, consistent with the status bar indicator.